**How do I know whether the Default environment is good enough for my Claude Code cloud sessions or whether I should set something up?**

Configure a cloud environment when **Default** falls short in one of three ways:

1. Claude needs to reach domains outside the default allowlist. Default has Limited network access, which covers package registries and other allowlisted domains.
2. Claude needs environment variables set for its sessions. Default defines none.
3. Claude needs dependencies installed before it starts working. Default has no setup script, so sessions begin with just the pre-installed tools.

Each need matches a row in the environment dialog at claude.ai/code: **Network access**, **Environment variables**, and **Setup script**. If none of the three needs describes your work, you have no need to go beyond Default.